**Neither side is sure to hear about a change in the link**

News of a link change can miss both parties. The developer is told nothing when a customer disconnects, by webhook event or by email. The customer may miss Anthropic's messages, because neither sending nor delivery is guaranteed. A product closes these gaps by deciding how often to check that customers are still linked, by notifying a customer directly when it unlinks them, and by not leaving link confirmation to email. These tasks fall to every app that uses Linked billing, currently a beta feature of Claude Platform.